**Q: My upload to the Claude API failed with a 400. Where in the response do I find the specific reason? The status alone tells me very little.**

Look inside the response body at `error.details.error_code`. The Upload File endpoint (`POST /v1/files`, among the beta Files methods) puts its method-specific codes there, for example `storage_quota_exceeded` or `organization_on_hold`. All five of those specific codes share HTTP status 400, so the status can't tell them apart and this nested field is what you should branch on.

Keep a fallback path too. Like any method in the Claude API, Upload File can also return the general HTTP errors, so a failure isn't limited to its own list of codes.